Code that assumes a Claude API stream holds only text misses two other possibilities: the response may also contain thinking blocks or tool use. Treating each kind appropriately requires looking at the events. With the Anthropic Python SDK, the object returned by `client.messages.stream()` can be iterated directly, and every event it yields has a `type` to test. The loop is written `for event in stream:`.

```python
with client.messages.stream(
    model="claude-opus-5-6",
    max_tokens=64000,
    messages=[{"role": "user", "content": "Compare two sorting methods"}]
) as stream:
    for event in stream:
        if event.type == "content_block_delta":
            print(event.delta.type)
```